**Q: For Zoom Meeting SDK raw share frames, all three buffers are width × height bytes, correct?**

Only the Y buffer has that size. Raw share frames are in YUV I420 format, as the Windows screen share example in the partner-built Zoom plugin (Anthropic's knowledge-work-plugins repository) spells out. The Y plane holds luminance and is width * height bytes. The U and V planes hold chrominance, and each is (width/2) * (height/2) bytes. A 1280x720 frame would therefore have 921,600 bytes of Y and 230,400 bytes each of U and V. The example computes one size for Y and a second size shared by U and V:

```cpp
unsigned int ySize = width * height;
unsigned int uvSize = (width / 2) * (height / 2);
```